**Anthropic's answer to a check**

The answer that Anthropic returns for each check from Claude Code's self-hosted Agent Proxy flows from Anthropic to the proxy. A check is the description of a session's request that the proxy sends before forwarding it. The answer can carry secrets and tokens, drawn from the credentials saved in your organization's settings. Anthropic stores those saved credentials.